A freelance developer building a travel-guide prototype reads through some LlamaIndex code and notices that the line creating the Claude model has no key in it. He has a Claude API key ready but cannot see where it belongs.

In the Claude Cookbook recipe "Multi-document agents" (published March 2, 2024), the key is supplied through the environment variable `ANTHROPIC_API_KEY`. The Python notebook sets it with `os.environ` in a step that comes before the LLM is created:

```python
import os
os.environ["ANTHROPIC_API_KEY"] = "YOUR Claude API KEY"

from llama_index.llms.anthropic import Anthropic
llm = Anthropic(model="claude-opus-5-5")
```

The developer replaces the placeholder text with his own key. As the recipe writes it, the `Anthropic` object for Claude Opus 5.5 takes only the model name, and the key lives in the environment variable.